`manifest.userConfig` holds plugin options in Claude Code, and version 2.1.83 made these options available externally. With them, a plugin can prompt for configuration at enable time. Values marked `sensitive: true` get separate storage that depends on the platform: macOS keeps them in the keychain, and other platforms keep them in a protected credentials file.